**Q: Our website already has a Sign in with Claude button. I was going to make a second OAuth app for our connector to keep things tidy. Any downside?**

Yes, and it affects your users' accounts. Use one OAuth app for both your product and your connector. Each app gives a person a different identifier, the `sub` claim in the ID token from `auth.claude.com`, and `sub` is what you use to find someone's account. With two apps, a person who signs up on your website arrives under one `sub` and then shows up under another when they add the connector in Claude, which can lead to two accounts for one person.

In the Claude Console, go to **OAuth apps**, open the app that your website already uses, and set it up for your connector. Signing in with Claude is in beta.